Microsoft 365 Admin Center caches an uploaded Office add-in manifest by two elements taken together: `<Id>` and `<Version>`. A manifest is the XML file that an admin uploads to deploy an add-in such as the Claude Office add-in. When a manifest is re-uploaded with the same version, the upload is silently ignored. Anthropic's claude-for-msft-365-install plugin, in the anthropics/financial-services GitHub repository, documents this caching in its `/claude-for-msft-365-install:manifest` command.